The person reads the reply, so a document left only in a file has not been seen or checked. Each document is therefore printed complete in the reply; a Word or Excel copy may be saved alongside it, though never as `.txt` and never as a substitute. Records handed between skills are saved and summarised rather than dumped as raw YAML, and Claude asks whose name goes on an approval instead of reading it from the account. Claude for Manufacturing's `inspection-to-capa` skill sets these output rules.